`order_by` determines which cursors and time filters an organization-wide List chats query (no `user_ids[]`) accepts in the Compliance API for Claude Enterprise. Cursors are opaque values bound to the sort key, so an `after_id` issued under `created_at` is rejected with a 400 error under `updated_at`, and the reverse holds too. Time bounds must match as well: `updated_at.*` goes with `order_by=updated_at`, while `created_at.*` goes with the default, `order_by=created_at`.